To switch a Claude Managed Agents scheduled deployment between an agent that waits for tool results and one that continues while calls run, update the deployment. The new behavior starts with the next run, since every run's session takes a copy of the deployment's setting. The field to send is `async_tools`, and it can also be supplied when the deployment is first created.